**Q: There seem to be two "pin" events for artifacts in Claude's activity feed. What's the difference, and does pinning open an artifact up to more people?**

They describe pins in two different places, and neither changes who can open the artifact. In the Claude Compliance API (`GET /v1/compliance/activities`), `claude_artifact_organization_pin_updated` records an artifact being pinned so that members see it first among the organization's shared artifacts, or that pin being removed. `claude_artifact_type_pin_updated` records an artifact being pinned or unpinned for an artifact type. An example of the second is a design system pinned so that every member sees it in their picker. To follow changes in access, query `claude_artifact_sharing_updated` instead of either pin type.